**Role picker shows empty labels**

*Internal tool, Claude Enterprise, dropdown filled from the RBAC roles list. The rows are there, the text isn't. We bind to `name`.*

Bind to `display_name`. On Anthropic API version `2026-10-21`, listing or retrieving RBAC (role-based access control) roles returns `display_name`, and `name` is no longer part of the response. The request still succeeds and nothing warns you, so the dropdown gets its rows with nothing to print. Newer SDK and `ant` CLI releases send `2026-10-21` by default, so an SDK upgrade alone can trigger this. Update both places, the list call and the single-role retrieve. In the SDKs, these endpoints sit under `client.beta.organization.rbac_roles` (Python spelling).